**I'm the AWS account admin. Why is `s3:DeleteObjectVersion` denied under `slab/`?**

*I have broad permissions, yet the EFS bucket rejects the call.*

The bucket policy blocks it on purpose. A customer-owned Amazon S3 bucket for Enterprise Frontier Safeguards (EFS, beta) carries a statement named `NobodyHardDeletesSlabVersions`, which denies `s3:DeleteObjectVersion` under `slab/` to every person and every role. You're included, and so are Anthropic's roles.

As a result, only the bucket's lifecycle rules can permanently delete an object version under `slab/`. That protection rests on two conditions: versioning stays on, and the bucket policy keeps the statement. Other prefixes, such as `media/`, have no equivalent statement.